**`tab` and `session_id` on `desktop_local_policy_check_failed`**

`tab` and `session_id` are attributes of `desktop_local_policy_check_failed`, the event that Claude Desktop sends to a collector when Claude Code managed settings on a device lack a limit from the organization's policy. The `tab` value is `code` for a Code session and `cowork` for a session in the Claude tab. The `session_id` value is Claude Desktop's ID for the session that got Claude Code's answer to the policy check.